`--input-format` sets the format of the input that the Claude Code CLI takes in print mode, the `-p` form. It offers two options, `text` and `stream-json`. The following command selects `stream-json` for input and uses the separate `--output-format` flag to select it for output too:

```bash
claude -p --input-format stream-json --output-format stream-json --verbose
```